**Q: If I run our articles through content-accessibility-review, it won't certify them as compliant, correct?**

Correct. The content-accessibility-review skill, one of the 16 Agent Skills in the Content Writer Skills - Automations.app plugin in the Claude marketplace, does its review without claiming formal compliance. According to the plugin's listing, it reviews both written and visual content. It looks at whether the wording is accessible, at the headings, at whether links are descriptive, at equivalent text, and at whether instructions are understandable. The result is an editorial review of those points and carries no claim that the content formally complies.